`io.modelcontextprotocol/tasks` is the capability for the Tasks extension of the Model Context Protocol (MCP), which lets a server return an asynchronous task handle for a `tools/call` request. SEP-2663 (created 2026-04-27) states that the extension is not defined under protocol version `2025-11-25`. Servers MUST NOT treat the capability as enabling tasks when that version is in use. A request from such a client proceeds as though the client had declared no task capability at all.